**Q: Experienced backend dev, new to LLMs. Our Claude support bot is slow because every prompt is enormous. What's the standard technique, mechanically?**

The technique is Retrieval Augmented Generation (RAG), which Anthropic recommends for reducing long context latency in a Claude support chatbot. It has two moves:

1. Convert your information into vector representations with an embedding model, such as those from Voyage AI by MongoDB.
2. For each customer query, dynamically retrieve the information relevant to that query, rather than including all possible context in every prompt.

The result is a more scalable and responsive system. One boundary applies: embedding-based RAG is not sufficient for real-time information such as account balances, which calls for tool use.